Claude Security, the beta feature in Claude.ai that scans codebases for vulnerabilities, has one plan requirement and one seat requirement. At the organization level, there must be an active Claude Enterprise account. At the individual level, each person who uses Claude Security must hold a seat that includes Claude Code. Both conditions have to be in place before someone can use the feature.